A finance operations analyst wants Claude to post a revenue summary in Slack every Monday with nobody at the keyboard. His IT colleague asks whether an unattended run is handled more loosely than a typed request, and whether the data warehouse key sits next to the running code.

With Claude Tag, which runs Claude in Slack channels, the trigger makes no difference. Every channel request follows the same path, whether a person typed it or a schedule started it. The request runs in an isolated sandbox, and the credentials the organization provisions aren't placed in that sandbox.

The Monday summary is therefore handled like a question asked by hand on Tuesday afternoon. In an Anthropic-hosted environment, Agent Proxy, the network layer between the sandbox and external hosts, injects the warehouse credential outside the sandbox at request time.